`IZoomSDKAudioRawDataDelegate` is the Zoom Meeting SDK interface that a meeting bot subclasses to receive raw audio. A meeting bot is a headless application that joins a Zoom meeting as a participant. The meeting-bots guide in the partner-built Zoom plugin (GitHub repository anthropics/knowledge-work-plugins) names its subclass `AudioRawDataDelegate` and registers an instance through the helper returned by `GetAudioRawdataHelper()`. The guide makes that subscription after the bot has joined the meeting.

```cpp
class AudioRawDataDelegate : public IZoomSDKAudioRawDataDelegate {
    // audio callbacks
};

// Subscribe after joining meeting
auto* pRawDataHelper = GetAudioRawdataHelper();
pRawDataHelper->subscribe(new AudioRawDataDelegate());
```